A founder tells the developer of her Claude API résumé-feedback service, "You have $300 to make this faster." The developer takes that as permission to test and adopt options that raise the price of every résumé processed.

The founder answered one of two questions. A measured latency search, which compares many speed changes on an eval (a scored task set), needs two separate spending decisions. The first is the budget for measuring, in dollars and time. It can cover the whole plan, or a smaller plan with a note of what it leaves out.

The second is the cost limit per task, needed because the plan puts paid levers (speed changes that cost more) on the table. A budget for measuring is not a cost limit per task. The developer still has to ask how much each résumé may cost, and both decisions go with the plan.